Whenever Tomás needs Claude Code to follow a charting library's instructions, he opens the page in a browser, copies several paragraphs and pastes them into the terminal. The copying is unnecessary, because Claude Code has a built-in tool called WebFetch that looks something up on a web page.

Tomás can give Claude the address and say what he wants to know. The URL can also come from Claude itself, for example from a WebSearch result.

WebFetch works differently from pasting, and that difference shapes how he should ask. For most pages, Claude doesn't see the full text. It asks a question about the page, and a separate model call reads the page and returns an answer. The reply can leave out anything Claude didn't ask about, so Tomás names what to look for. In the terminal, `Ctrl+O` shows the question and the answer.